**Is saving the new access token enough?**

*After a Linked billing refresh I only update `access_token` in my store. The refresh token is permanent, right?*

It isn't. In Claude Platform OAuth (beta), a `200` from the token endpoint carries four values: `access_token`, a new `refresh_token`, `expires_in` and `refresh_token_expires_in`. The refresh token you sent has been replaced, and sending it again after 30 seconds ends the customer's connection.

Save both tokens and both expiry times. Anthropic's Python sample notes the time before the request goes out, then adds each lifetime to it to get Unix seconds:

```python
issued_at = int(time.time())  # before sending
response = httpx2.post(TOKEN_URL, json=request, timeout=REQUEST_TIMEOUT)
# ... handle failures; on a 200:
body = response.json()
access_token = body["access_token"]
refresh_token = body["refresh_token"]
expires_at = issued_at + body["expires_in"]
refresh_expires_at = issued_at + body["refresh_token_expires_in"]
```